Tokens can show up in Claude Platform's beta Usage and Cost Analytics API with no matching token cost. That happens when the requests ran under a Priority Tier commitment: the `/cost` endpoint adds zero token cost for them, and the commitment fee is absent from the data. To see this traffic, look at the `/usage` endpoint, where it carries `service_tier: "priority"`.